Zoom's Whiteboard MCP (Model Context Protocol) server offers two endpoints, one for each transport, as listed in the `zoom-mcp/whiteboard` skill of the partner-built Zoom plugin for Claude. Streamable HTTP is the recommended transport, and SSE (server-sent events) is the fallback. The two URLs share the same host and base path and differ only in the final segment:

```text
Streamable HTTP (recommended): https://mcp-us.zoom.us/mcp/whiteboard/streamable
SSE (fallback):                https://mcp-us.zoom.us/mcp/whiteboard/sse
```